Whether the age of a search result should strongly affect confidence depends on what the user asked. A status query calls for heavy weight on how recent each result is, whereas a policy or factual query places less importance on recency. Claude is given this distinction alongside a freshness scale in the knowledge-synthesis skill, which is part of the enterprise-search plugin in Anthropic's anthropics/knowledge-work-plugins repository.